Context editing lets a harness make a Claude Fable 5.2 conversation shorter without the Messages API refusing the request over invalid thinking blocks. Compaction is the other option, on one condition: no earlier turns may be kept after the summary. Both matter because Claude Fable 5.2 uses preserved thinking, under which a harness's own changes to the system prompt, tools, or an earlier message invalidate the thinking blocks that follow, and the Messages API rejects such requests by default.